**Enterprise Data Controls and platform customers**

Enterprise Data Controls is not something a platform can offer to its own customers, unlike Enterprise Frontier Safeguards (EFS). A developer reading a customer's Claude Platform user profile for EFS should take the status from `programs.efs` and disregard the field that reports Enterprise Data Controls, since it doesn't apply to platforms offering EFS. The field to leave aside is `programs.edc`.